**URL and location of the Claude Opus 5.5 system prompt**

The Claude Opus 5.5 system prompt, meaning the one used on claude.ai and in the Claude apps, is filed under the release notes of the Claude Platform docs. The path reflects this, running through `release-notes`, then `system-prompts`, and ending in the model ID `claude-opus-5-5`. Written out in full, the address is https://platform.claude.com/docs/en/release-notes/system-prompts/claude-opus-5-5.